**Building an agent in the Agent SDK workshop without writing code**

Someone who wants to build an agent for a chosen use case without programming can do so in Anthropic's Agent SDK workshop. The tools and sub-agents already exist, so what remains is choosing a combination, writing the prompt that instructs it and trying changes in fast rounds. This part of the workshop is called the breakouts, and it lives in the `02-breakouts` directory of the `anthropics/agent-sdk-workshop` repository.